An observability platform fed by the Claude API's OpenTelemetry export may show one span twice, or may never receive a particular span. Both outcomes are possible by design. Repeats are filtered out by matching on trace ID and span ID, and they occur because delivery is at least once. A span that goes missing before it is delivered can't be resent by the API, since delivery to a telemetry destination is also best effort.